**Getting a well-formed Skill file from a plain request**

To obtain a correctly organized Skill file with suitable frontmatter and body content, a developer only has to ask Claude to create one. No preparation is needed beforehand: neither a custom system prompt explaining the format nor a helper skill about writing skills. The output is the `SKILL.md` of an Agent Skill, a format and structure that Claude models work with natively.